**How to audit a Claude API application for missing and unnecessary tools**

A tool, in the Claude API, is an operation with a schema that Claude can ask to have run. An application can misjudge tools in either direction, so audit each call site twice.

**Pass one: find places that lack a tool.**

1. Search the codebase for regular expressions applied to Claude's replies. A pattern that extracts a choice or verdict marks a decision that should be made as a tool call, with its structure moved into the schema.
2. List the consumers that expect specific fields. Where downstream code wants a JSON object and receives a paragraph containing the values somewhere, define a tool so the schema fixes the shape.
3. Check the rest against the full set of good fits. Tools are right when text alone falls short: performing actions with side effects, obtaining fresh or external data, producing guaranteed-shape output, and calling systems you already have.

**Pass two: find tools that add nothing.**

1. Flag call sites that summarize, translate or answer general-knowledge questions. Training alone covers these, so a tool round trip is unneeded.
2. Flag single-exchange Q&A that changes nothing. With no operation to run, a tool has no job.
3. Compare delay with work. A tool call never costs less than one additional round trip, and on a lightweight task that overhead can be larger than the task. Drop the tool where waiting on it would dominate a trivial response.

As an example, a ticket summarizer whose output a person reads needs no tool. A ticket router that currently matches the word "escalate" in Claude's reply does need one.